Austin Lau, a growth marketer at Anthropic, treats Claude's ad copy in his Claude Code workflow as a starting point. "Claude is a great brainstorming partner, but sometimes it doesn't get it right on the first try," he said in Anthropic's January 2026 article, so he goes back and forth to refine the copy. He checks whether the value proposition lands, whether the tone is right and whether a headline stands out from competitors. He also said all the copy and examples provided to Claude were written in partnership with Anthropic's product marketing and copywriting teams.